**Project and chat time limits that disagree**

A consulting firm's Claude administrator, who holds the Owner role on an Enterprise plan, is planning two different time limits: a short one for conversations and a longer one for projects. A colleague asks which of the two wins when they differ, since much of the firm's client work happens in chats inside projects.

These limits are configured with custom data retention controls, the Claude Enterprise plan feature for managing how long conversation and project data is stored. The precedence rule is that custom retention periods set for projects supersede the custom retention periods for any chats.

The administrator should therefore choose the project period knowing that it takes priority over the chat period. The minimum period is 30 days. Saving a change immediately deletes data that falls outside the new period, with no way to recover it.